**Orca Security and Claude Enterprise**

Orca Security extends its unified platform to Claude Enterprise through an integration with the Claude Compliance API, which Anthropic offers so that security and compliance tools can monitor Claude activity. Security teams gain visibility into Claude identities, access, AI workspaces, and the sensitive data within them. They use that visibility to surface risk, enforce least privilege, and track compliance. Connection steps are in the Orca Security setup guide.